**Q: We run a hosted product and also ship a desktop app. Which licenses does the claude-for-legal `oss-review` skill say to worry about for each?**

The skill, from the ip-legal plugin, gives different lists for the two deployment models.

For the SaaS product, the licenses that materially matter are AGPL, because of its network trigger; permissive licenses whose attribution needs to appear in any UI; and SSPL, BUSL or Elastic if the software is being repurposed as a competing service.

The desktop app counts as a distributed binary, meaning compiled code shipped to users. There the skill names GPL, LGPL, MPL and EPL, all of which trigger on distribution, plus permissive attribution. Its output is a first-pass classification, and anything rated strong copyleft goes to an attorney before shipping.